**Q: I'm new to this. Where do I find the website logins I've let Claude keep, and what can I change there?**

Go to Settings > Capabilities > Saved logins and select the login you want. From there you have three options. You can switch between "Ask every time," where you approve each sign-in with your passkey, and "Always allow," where Claude can sign in without asking. You can select "Update password" to change the saved copy. You can also select "Remove," which deletes the login and can't be undone. Viewing or exporting a saved password isn't possible. Saved logins are in beta, rolling out gradually on Pro, Max, and Ultra plans, and you can see and manage them only while you're in the US.